What happens to a session's old files when you leave 0.16.x or earlier and move forward again depends on what became of the session. In self-hosted Claude Managed Agents on Docker Compose, a session that wasn't archived, deleted, or lost in a restore finds its pre-rollback files in `/workspace` once more. For a session in any of those three states, the upgrade deletes its volume, so make a copy while the rolled-back release is still in place.